Tomás, a backend developer at a publishing house, has his web server forward requests for the bare host to another path. After removing that rule, his gateway still fails registration for Claude, now answering 503.

Both problems break the connection check in Claude Tag's **Federated agent access**. The check, run from the **Connect a gateway** dialog, sends an empty `POST` to the address itself and won't follow a redirect, so the gateway must reply directly there. It expects 401 or 403 for a token whose subject isn't the organization and 2xx for a token for the **Control subject**. Any other status counts as a failure.

A 503 is one such status. It usually means the gateway can't reach `https://identity.anthropic.com`, where it fetches the signing keys. Tomás should verify that the gateway can connect to that host, then rerun the check.